Work should stay with one agent when its parts depend heavily on one another. Planning a feature, building it and testing it draw on too much of the same context to be separated. Components that need constant back-and-forth, and tasks whose agents would often have to synchronize what they understand, are also better kept together. Anthropic's January 2026 article "Building multi-agent systems: When and how to use them" lists these three cases as problematic decomposition boundaries: sequential phases of the same work, tightly coupled components, and work requiring shared state.